**Custom media pointers in `ZoomVideoSDKSessionContext`**

`ZoomVideoSDKSessionContext`, the structure for joining a session in the Zoom Video SDK for Windows, ends with four pointers for custom media. `externalVideoSource` points to a video source for injection, and `virtualAudioMic` to a virtual microphone for injection. `virtualAudioSpeaker` points to a virtual audio speaker, and `preProcessor` to a video preprocessing object. In the Zoom plugin's API reference, within Anthropic's knowledge-work-plugins repository, they are declared as:

```cpp
IZoomVideoSDKVideoSource* externalVideoSource;
IZoomVideoSDKVirtualAudioMic* virtualAudioMic;
IZoomVideoSDKVirtualAudioSpeaker* virtualAudioSpeaker;
IZoomVideoSDKVideoSourcePreProcessor* preProcessor;
```